`AWS_ACCESS_KEY_ID`, `AWS_SECRET_ACCESS_KEY` and `AWS_SESSION_TOKEN` are the environment variables from which a Claude Platform on AWS client can read AWS credentials for SigV4 signing. They rank second in the standard precedence chain that clients such as Python's `AnthropicAWS` follow. Only credentials passed explicitly as constructor arguments outrank them. Both of these sources come ahead of the shared profile and of an assumed role or instance metadata.